A developer at a property management company is adding a conversation window to the tenant portal, so residents and maintenance staff can message each other. The portal is built in Angular with DevExtreme, and she needs to show the messages properly and keep track of who is who.

DevExpress's Dx Devextreme plugin for Claude includes a skill called devextreme-chat. It helps developers use the DevExtreme Chat component, known as dxChat. The topics it is meant for include Chat configuration, rendering messages and managing users. Rendering messages corresponds to displaying the conversation, and managing users corresponds to handling tenants and staff as participants. Besides Angular, the skill applies to React, Vue, jQuery and ASP.NET Core Controls.